Two mobile developers compare the output of `claude --version` on their Macs, and Kenji's number is lower than his teammate's even though he installed Claude Code through Homebrew that morning, straight after `brew update`. He wants the newest build.

Homebrew carries two casks (its installable app packages) for Claude Code. The `claude-code` cask tracks the stable channel and typically runs about one week behind the latest release. The `claude-code@latest` cask delivers the newest version. Kenji installed the first one, which explains the gap.

For the stable channel:

```bash
brew install --cask claude-code
```

For the newest version:

```bash
brew install --cask claude-code@latest
```

Since Kenji wants new releases without that week's lag, `claude-code@latest` is the cask for him. Unlike a native install, a Homebrew install of Claude Code doesn't update itself by default.